**I assumed that whenever Anthropic ships a new Claude feature, I need to go back and add it to each custom role by hand. Is that right?**

Only for some roles. On Claude Enterprise plans, the answer depends on the Capability access option chosen on the role's Capabilities tab. A custom role set to "All capabilities" or to "All generally available" gains new capabilities on its own as they launch, with no edit from you. The first option covers beta and research preview capabilities too, while the second covers generally available ones. A role set to "Only selected" contains just the capabilities an admin has picked. If you want to decide feature by feature what a group gets, "Only selected" is the option to use.